A consultant is pitching her partners on letting an AI agent loop on the same prompt until a project is finished. One partner asks whether anyone has built anything real that way and what it cost.

The README of Anthropic's Ralph Loop plugin for Claude Code reports three results for the Ralph approach, under the heading "Real-World Results". In Y Combinator hackathon testing, 6 repositories were generated overnight. One $50k contract was completed for $297 in API costs. An entire programming language called "cursed" was created over 3 months.

The consultant should present these as the README's own claims about the approach. The cost figure describes a single contract, and the $297 refers to API costs. The same README says Ralph suits well-defined tasks with clear success criteria and is not good for tasks requiring human judgment or design decisions.